`.async_tools(...)` is a method on `SessionCreateParams` in the Anthropic Rust SDK that controls the async tools setting of a Claude Managed Agents (beta) session. Passing it `BetaManagedAgentsSessionAsyncToolsParams::enabled()` turns async tools on. The method is called after `.build()`, and both types are imported from `anthropic::types::beta::sessions`.

```rust
use anthropic::types::beta::sessions::{
    BetaManagedAgentsSessionAsyncToolsParams, SessionCreateParams,
};

let params = SessionCreateParams::builder()
    .agent(&agent_id)
    .environment_id(&environment_id)
    .build()
    .async_tools(BetaManagedAgentsSessionAsyncToolsParams::enabled());
```